A retired surveyor named Owen volunteers as secretary for his allotment association. He wanted help turning rough meeting notes into minutes, but he assumed that AI tools needed special commands. His first attempts were clipped keyword strings like "minutes format notes short."

Claude, Anthropic's AI model, is used to "speaking" conversationally, so Owen can instruct it in English, in the same full sentences he would use with a person. A prompt, meaning the instruction given to Claude, could read:

```
I'm the secretary of an allotment association. Turn the notes
below into formal minutes, with one paragraph per agenda item
and a list of agreed actions at the end.
```

Conversational wording still has to be precise. Claude has no context about Owen, his task or his association, so his English instructions should say very specifically what he would like done.